**No route to the API during a Claude Code cloud-session command**

When your machine has no route to the API, Claude Code cannot load your organization's policy for cloud sessions. A shell command that starts, resumes, or messages a cloud session, such as `claude --teleport`, then reports the unreachable host and points you to the network or proxy. On v2.1.296 or newer the text is `Cloud sessions aren't available: couldn't reach api.anthropic.com to load your organization's policy. Check your network or proxy.`